Before approving a new plugin for her team, Adaeze, a technical support lead at a payments company that uses Plaid, wants to know exactly which operations it exposes. She opens the Plaid Developer Tools page in the Claude marketplace on claude.com and reads its "Tools" list, which names four:

```
plaid_debug_item
plaid_get_link_analytics
plaid_get_usages
plaid_list_teams
```

Every name starts with the prefix `plaid_`. The listing gives the names without further detail on each one, but it describes the plugin as a whole: it is meant to monitor, debug, and optimize a Plaid integration, and it enables developers to build agents that fetch Plaid Link conversion insights, usage metrics, and Item diagnostics using the Anthropic API. Adaeze copies the four names into her approval note.